The job-post-builder skill in Anthropic's Small Business plugin covers the case where Phase 2 finds no existing job post, interview guide or offer letter. Claude then builds the document from scratch and uses that phase's reference file as the full template. It skips the merge question, the check about adding missing parts to a user's own document, because there is nothing to merge with.